Before asking the Claude app to research vacation destinations, a user should make sure that Claude can reach the web. How that happens depends on the version of the app. With the new Claude experience, nothing needs to be switched on, because Claude runs searches whenever they are useful and no toggle is shown. Otherwise, the control to look for sits in the chat bar and is labeled Web Search, and it should be enabled ahead of the first research prompt.